**Tool changes, fallbacks and thinking display in the Java SDK, July and August 2026**

A further thinking display mode, in beta and named `updates`, came to the Anthropic Java SDK on 2026-08-26 with release 2.58.0. Fallback handling had grown on 2026-07-24 in release 2.52.0, which brought a default option for server-side fallbacks and more client-side fallback credit token types. Blocks for adding and removing tools, plus `tool_change` events, were in 2.52.0 as well. On 2026-08-07, release 2.53.0 added the beta called `mid-conversation-tool-changes-2026-07-01`.